**Q: What fields come back for each destination in `anthropic_telemetry_destinations`?**

Every entry in the `items` list of this Anthropic Terraform provider data source has ten read-only attributes:

- `id`: the destination's unique ID (`tdst_...`).
- `created_at`: when it was created.
- `updated_at`: when its configuration or state last changed.
- `display_name`: a human-readable name, null when none was set.
- `endpoint_url`: the base URL of its OTLP/HTTP endpoint.
- `header_names`: names of the registered request headers.
- `state`: whether it receives deliveries.
- `traces`: its settings for the traces it receives.
- `delivery_health`: the most recent delivery results.
- `workspaces`: which of the organization's workspaces it covers.

The last four are nested attributes with their own schemas.